A staff engineer has been asked to choose a model for her team, and the leaderboard favorite disappointed everyone within a week. She wonders how a company whose product depends on models makes this decision.

Cognition, which builds the AI software engineer Devin, trusts its own engineers over any benchmark score. The reason is experience: it has watched models ace a benchmark and then fall apart once its engineers tried to use them. "We've been burned like this a bunch of times," says Silas Alberti, Cognition's SVP of Research.

The method is practical. Cognition's highest-taste developers put each new model through a real day of work, and the bar is whether the resulting code is something they would actually keep. Alberti sums up the stance on evaluations in four words: "we trust no eval."